**Async tools: two freedoms and one limit on replies**

Async tools, enabled when a Claude Managed Agents session is created, let the agent continue while tool calls run. For the client's replies to those calls, they grant two freedoms. A reply is accepted while the session is `running`, and replies may be sent in whatever order suits the client. They also set one limit: a reply must not be postponed until more calls have shown up. The server can hold a call back until others have been answered, so the extra calls might depend on the reply being withheld.